A Claude user who has lost track of which conversations they shared, when, and with whom can check all of them in one view. Every shared chat appears there with its date and the people who have access, and sharing can be switched off chat by chat. To reach this overview, go to Settings > Privacy and look under Shared chats.